**Four result types for a batched request**

Each request's processing result in the Claude API's beta Message Batches API takes one of four forms, whose names refer to success, error, cancellation and expiration. These are `BetaMessageBatchSucceededResult`, `BetaMessageBatchErroredResult`, `BetaMessageBatchCanceledResult` and `BetaMessageBatchExpiredResult`. The type that groups all four, and that represents the processing result for a request, is called `BetaMessageBatchResult`.